**`sandbox.network.tlsTerminate` (experimental)**

`sandbox.network.tlsTerminate` is an experimental Claude Code setting. It makes the sandbox proxy terminate TLS, which lets the proxy read the contents of HTTPS requests. The `mask` form of credential substitution requires it. Turning on TLS termination does not add any content filtering. The key is unset by default, so the proxy neither terminates nor inspects TLS.

```json
{
  "sandbox": {
    "network": {
      "tlsTerminate": {}
    }
  }
}
```